A team lead named Hana committed a rule to her repository's `.claude/settings.json` meant to swap every teammate's GitHub token for a placeholder inside Claude Code's sandbox. A colleague checked and found the real token still visible to sandboxed commands.

The cause is how Claude Code scopes `sandbox.credentials.envVars`. The key may appear in any settings file, but Claude Code drops `mask` entries from the project file `.claude/settings.json` and the local file `.claude/settings.local.json`. A `mask` entry, which replaces a value with a sentinel, belongs in the user file `~/.claude/settings.json` or in managed settings that the organization deploys.

Hana could commit a `deny` entry instead, which removes the variable, but she should know the effect first. Claude Code merges the `envVars` arrays from every settings scope the session loads, and when one variable appears with both modes, it applies `deny`. Her entry would override a teammate's personal `mask`.